**Q: We run Claude Tag in most of our channels, but in one of them `/invite @Claude` fails and Slack says I can't add apps there. What's different about that channel?**

That response points to the type of channel. Slack says you can't add apps when the channel is a Slack Connect channel, meaning one shared with another company, or a guest-restricted channel. Try an internal channel instead: run `/invite @Claude` in its message box, then mention Claude there. Don't confuse this with "You don't have permission to invite people to this channel", a separate message that appears when the channel or workspace limits who can add people.